Whether cache reads count against a workspace's input-token rate limit on the Claude API depends on which limiter type is chosen in Set Workspace Rate Limits. For a limit that leaves cache reads out of the count, the type is `input_tokens_per_minute_cache_aware`, which is also the type that the organization's input-token limit usually has on current models. For a limit that counts all input tokens, cache reads among them, the type is `input_tokens_per_minute`.